**Q: `srt-proxy` dies at start under Node with `read ENOTCONN`. I'm passing two pipes to the decider. What's wrong?**

The pipes are the problem. `srt-proxy`, the standalone proxy in Anthropic's Sandbox Runtime, can reach its decider (the process that allows or denies requests) through a two-stream form, `--decider-in` and `--decider-out`. Under Node, that form fails at start on pipes, whether anonymous or named, with exit code 2 and this message:

```
decider unavailable: write error: read ENOTCONN
```

There are two fixes if you stay on Node: hand it a socket pair, or switch to the single-descriptor `--decider-fd` form. The limitation is specific to Node, since Bun and the compiled binary take pipes in either form.